**Descriptions shortened instead of dropped**

Having many skills in Claude Code once meant that descriptions could be dropped when the list grew too long to fit. From January 5, 2027, they were cut down to fit and kept in shorter form. This handling of long skill lists arrived in Claude Code 2.1.359 and was reported for Bedrock, Vertex and Foundry.